**Platform support and model support are separate questions**

A statement such as "feature X works on Amazon Bedrock" describes a provider platform as a whole. A request, however, goes to one model through one endpoint or hosting option, and those narrower choices can change the answer.

On Bedrock, four models are reachable through a single endpoint, `bedrock-runtime`: Claude Opus 5.6, Claude Sonnet 5.6, Claude Fable 5.2 and Claude Mythos 5.2. For Opus 5.6 and Sonnet 5.6 the restriction stands unless Anthropic's docs add Mantle. With Fable 5.2 and Mythos 5.2, Bedrock-wide availability therefore does not settle what is supported, and the endpoint's own documentation page is where the gaps are listed.

Two features show how the levels diverge. Compaction is a beta feature on Bedrock. Yet for its on-demand, background and keep-tail forms, the docs list neither Fable 5.2 nor Mythos 5.2 on Bedrock, so an integration with those models should be built without them. Token counting is generally available on Bedrock, but whether it works there for Fable 5.2 and Mythos 5.2 has not been verified in either direction.

Microsoft Foundry adds a different model-level variable, the hosting option. Foundry has two: Hosted on Anthropic and Hosted on Azure. Claude Sonnet 5.6 is offered under both, while Claude Opus 5.6 is Hosted on Anthropic only. The option matters for tools, because Hosted on Azure offers web search only as the basic `web_search_20250305` and web fetch only as the basic `web_fetch_20250910`.